**Troubleshooting a Streamlit support bot built with the Anthropic Python SDK**

These entries concern Anthropic's example support app, in which a `ChatBot` class calls `claude-opus-5-6` and keeps the conversation in Streamlit's session state.

**Symptom: customers see the task prompt and the word "Understood".**
Those two messages are seeded on purpose. The first holds the task instructions as a user turn, and the second is a brief assistant acknowledgment:

```python
if "messages" not in st.session_state:
    st.session_state.messages = [
        {"role": "user", "content": TASK_SPECIFIC_INSTRUCTIONS},
        {"role": "assistant", "content": "Understood"},
    ]

chatbot = ChatBot(st.session_state)
```

Keep them in the history that the bot receives, and skip them at display time by looping over `st.session_state.messages[2:]`.

**Symptom: tool use blocks appear in the transcript.**
After a tool call, `ChatBot` appends messages whose content is a list of blocks, while ordinary turns are stored as strings. Render only the strings:

```python
for message in st.session_state.messages[2:]:
    if isinstance(message["content"], str):
        with st.chat_message(message["role"]):
            st.markdown(message["content"])
```

**Symptom: the bot cannot give a current account balance or policy details.**
Check whether it relies on embedding-based Retrieval Augmented Generation (RAG), which fetches stored information that matches a query. That approach falls short when a question needs real-time information. Switch those queries to tool use, in which Claude requests a tool and the application executes it. Tools can look up a customer's information, fetch the details of an order or cancel an order for the customer, so replies carry live data and the service becomes more personalized and efficient. The string check above keeps the resulting tool messages off the screen.